`updateVideoQualities()` is the Zoom plugin's example of dynamic quality adjustment in the Zoom Video SDK for Web. It counts participants with `bVideoOn`, passes the count to the helper `getQualityForLayout()` to pick a quality, and re-attaches each video: detach, attach at the new quality, clear the container, append the new element.

```javascript
async function updateVideoQualities() {
  const participants = client.getAllUser().filter(p => p.bVideoOn);
  const quality = getQualityForLayout(participants.length);

  for (const participant of participants) {
    await stream.detachVideo(participant.userId);
    const element = await stream.attachVideo(participant.userId, quality);

    const container = document.getElementById(`video-${participant.userId}`);
    if (container) {
      container.innerHTML = '';
      container.appendChild(element);
    }
  }
}
```